**Moving a Skills integration to Foundry: what changes?**

*Experienced with Agent Skills on the Claude API. Our tooling sends Messages API requests with Skills and has a job that pulls down each Skill version's content. Give me the gotchas.*

There are two. The first is the deployment type: Microsoft Foundry offers Agent Skills through the Messages API for all models, but only on deployments hosted on Anthropic, so confirm that yours is one. The second affects your download job. The skill version download endpoint is not supported on Foundry:

```
GET /v1/skills/{skill_id}/versions/{version}/content
```

The Messages API usage itself keeps the same form: list each Skill's `type` and `skill_id` in `container.skills`, and include the code execution tool, whose container runs the Skills.